Half of the Claude projects at a wind farm operator are private, and the developer asked to label them by site has no edit rights on most of them. In claude.ai, only people who can edit a project can set its project tags, the key-and-value labels attached to it.

An Admin API key with the project tag scopes (beta, header `ce-project-tags-2026-10-09`) is not bound by that rule. It reads and sets tags on projects across its organization, private ones included, apart from projects that return a `404` error. The developer sets the labels with `POST https://api.anthropic.com/v1/organizations/apps/projects/{claude_project_id}/tags`.

The same key has a second extra power that deserves care. It can remove the value of a tag key that the organization requires on newly created projects. People in claude.ai can change such a value but cannot remove it.